**Q: Our tutoring app on the Claude Messages API flips from "hints only" to "show full solutions" when a student gives up. Can that rule change mid-session without losing prompt caching on the history?**

Yes, on models that support mid-conversation system messages. Add the new instruction as a message with `"role": "system"`, placed directly after a user turn. The prompt cache for everything ahead of that message stays valid. Keep the message in the same position in every later request of the session. In Python, the history looks like this:

```python
messages = [
    {"role": "user", "content": "Help me factor x^2 - 9."},
    {"role": "assistant", "content": "What two squares do you see?"},
    {"role": "user", "content": "I give up."},
    {"role": "system", "content": "From now on, show full solutions."},
]
```

Confirm that your model supports the feature before you ship it.